**Q: I'm new to this. The AI usage policy Claude produced for our nonprofit feels heavy on "don'ts." Am I stuck with its layout, or do I have to start over?**

Neither. The structure Claude produces is a default, and you can ask Claude to reorder the sections if it feels too restrictive. For example: "Reorder this policy so the approved use cases come before the restrictions." Claude Academy's "Generate an AI policy" use case recommends that ordering when you present to staff, leading with permitted work such as donor communications, grant research and administrative tasks. Moving those approved uses forward frames the policy as enabling responsible use instead of just limiting behavior, while the restrictions remain in the document further down.